An administrator who wants users of Claude Desktop on 3P to choose from a fixed list instead of typing free text for a usage tag (beta cost label) supplies that list in the tag's definition. The list holds at most 1,000 entries, none longer than 80 characters. From Claude Desktop 20.10192.0, the in-app configuration window takes them one per line, and **Import CSV** adds them from a file. In the `usageTags` setting, the field carrying the list is `values`, for example `"values": ["Audit", "Tax"]`; leaving it out lets users enter any text.